Someone who wants to explore and debug Coralogix observability data from within Claude can look to the Claude marketplace, which has a plugin for that job. Observability data here means logs, metrics and traces. The plugin is named simply Coralogix, and its marketplace page is found at claude.com/marketplace/plugins/coralogix.